A podcast editor has always entered Claude through his Google account, but he now wants the two separated and would rather receive a link by email each time.

He can unlink Google from Claude and use only the emailed login link from then on. In Google's list of connections, he locates "Claude by Anthropic" and clicks it. He clicks "See details," and then clicks the "Stop using Sign in with Google" button. Afterward he logs in to Claude with "Continue with email."

The same steps are the recommended fix for someone having problems with Google login to Claude. That person clears the existing connection in this way and then tries "Continue with Google" again.